# Questions about winding down a tool-heavy agent

*My Claude agent loops through tools for hours. How do I bound its overall token use?*

Total consumption can climb significantly across many tool-use iterations. On the Messages API, one approach builds on threshold compaction (beta `compact-2026-01-12`, edit type `compact_20260112`), which summarizes older context at a token trigger. Enable `pause_after_compaction`, count the pauses in your own code, and use the count to approximate cumulative usage.

*What is the formula?*

Multiply the number of compactions by the trigger: `n_compactions * TRIGGER_THRESHOLD`. Compare the result with your `TOTAL_TOKEN_BUDGET` using `>=`. A 100,000-token trigger paired with a 3,000,000-token budget is one example. The counter and the budget are client variables, and the result is only an estimate.

*What do I do when the estimate reaches the budget?*

Append a user message that asks for a conclusion, such as "Please wrap up your current work and summarize the final state." The task then ends gracefully instead of being cut off.

*What will the model know when it writes that final report?*

For work that preceded the `compaction` block, it has the summary alone. Earlier thinking blocks aren't carried forward. If you supply custom `instructions`, list what the summary must keep, for example finished steps and open items. On Claude Opus 5.6 and Claude Sonnet 5.6, among other models, custom `instructions` also limit the summary to the visible conversation.

*Should I delete old messages at each pause?*

You may, though you don't have to: the API ignores all content ahead of a `compaction` block, so both a full list and a list starting at the block are accepted. Async tools change this, because a call may still be running at the block, and only keeping the originals is always safe. Keep them as well when the block's `content` is `null`.